**Q: What does a failed Claude Enterprise sign-out response look like on the wire? I'm writing the parser.**

The beta Admin API endpoint `POST /v1/organizations/users/{user_id}/sign_out` uses the standard Claude API error body. This is the 400 for trying to sign out the primary owner:

```json
{
  "type": "error",
  "error": {
    "type": "invalid_request_error",
    "message": "...",
    "details": {
      "error_code": "cannot_sign_out_primary_owner"
    }
  },
  "request_id": "req_018EeWyXxfu5pfWkrYcMdjWG"
}
```

The top level holds `type` (set to `"error"`), `error` and `request_id`. Inside `error` are `type`, `message` and `details`. Branch on `error.details.error_code`, which carries the specific code. Here `error.type` says only `invalid_request_error`, while the nested code identifies the primary-owner case.